# How to serve the Claude Desktop usage endpoint from your LLM gateway

Claude Desktop can show each user their limits under **Settings > Usage**. A Claude apps gateway that sets a spend limit needs no further setup for this. Any other LLM gateway has to answer a usage request from the app.

1. **Add the route.** Serve `GET /api/oauth/usage` under the gateway's base URL. With a base URL of `https://llm-gateway.example.corp/claude`, the full address is `https://llm-gateway.example.corp/claude/api/oauth/usage`.
2. **Identify the caller.** The user's credential arrives as `Authorization: Bearer`. From version 19.56994.0, Claude Desktop also sends the headers that you configured.
3. **Answer from the gateway itself.** Don't pass the request on to a model provider, because the provider's answer isn't about the user.
4. **Return `200` with that user's limits.**

```json
{
  "limits": [
    {"kind": "session", "percent": 42, "resets_at": "2027-01-05T15:00:00Z"},
    {"kind": "weekly_all", "percent": 18, "resets_at": "2027-01-11T00:00:00Z"},
    {
      "kind": "spend",
      "group": "monthly",
      "percent": 54,
      "resets_at": "2027-02-01T00:00:00Z",
      "is_active": true
    }
  ],
  "extra_usage": {
    "is_enabled": true,
    "monthly_limit": 50000,
    "used_credits": 27140,
    "utilization": 54,
    "currency": "USD"
  }
}
```

The `limits` list is required and has one entry for each limit. A `kind` of `session` means a 5-hour limit, `weekly_all` means a weekly limit, and `spend` means a spend limit. Omit any kind that your gateway doesn't have, and send an empty list when the user has no limit.

Check how your users authenticate before you build the route. Single sign-on with your identity provider and credential helpers need Claude Desktop 19.56994.0 or later. With sign-in that the gateway runs itself, the notice above the message box needs that version, while earlier versions show the limits under **Settings > Usage**. With a static API key or the `x-api-key` auth scheme, the app doesn't request the limits.